**Q: Which plans get Claude Cowork, and does it matter whether I use the app or the website?**

Claude Cowork, the mode in which Claude executes multi-step tasks for you, is available on paid plans: Pro, Max, Ultra, Team and Enterprise. The surface you use does matter.

- **Claude Desktop:** Cowork is on all paid plans, for macOS, Windows and Linux (beta). You can download or update the app at claude.com/download.
- **Web and Claude Mobile:** Cowork is on Pro, Max, Ultra and Team plans, and it is in beta on Team. On Enterprise plans, it is available on these two surfaces only when an owner enables it.

An Enterprise user who can't find Cowork on the web or on a phone should therefore ask an owner whether it has been enabled.